**Q: Is `thread.update(...)` on the Claude message thread helper a one-turn override? And does it hit the API?**

Neither. In the SDK helper for message threads (beta, header `message-threads-2026-08-12`), an update makes no request, and the new values hold for all later turns. The forms differ by language: `thread.update(...)`, C# `thread.Update(p => p with { ... })`, Go `thread.Params.MaxTokens = ...`, Java `thread.update(b -> ...)`, and PHP `$thread->update([...])`.

Not every field can move. After the thread has its first response, the helper refuses any turn that changes `system` or `tools`. The API also rejects a changed fixed field, one that must match the value stored with the thread, with a 400 `thread_fingerprint_mismatch` error. Those changes need a new thread from the params or a fork updated before its first turn.